**Q: My MCP tool returned `isError: true`, but the task status says `completed`. That has to be a server bug, right?**

No, that is the intended behavior. Under the MCP Tasks Extension proposal SEP-2663 (created 2026-04-27, status Final), `completed` means the request finished successfully and its output is available in the task's `result` field. The definition explicitly includes tool calls whose results have `isError: true`.

A tool that reports an error inside its result has still produced a result, so the task ends as `completed`. Your client should look inside `result` to learn whether the tool flagged an error instead of relying on the status alone. The separate `failed` status is reserved for JSON-RPC errors during execution. SEP-2663 is a historical record of the accepted design, and the current MCP specification governs any later changes.